Design and Slides are features of Claude Desktop on third-party (3P) that let users ask Claude for a design, such as a wireframe, or a slide deck, and edit the result directly in the artifact. They require version 4.16336.0 or later and are off by default. Two restrictions apply to the results. Sharing a design or deck with other users isn't available, and designs and decks can't use connectors.